A community radio station sends Claude a pile of program listings to rewrite, and its scheduler needs two things to remember: a handle for checking on the job later and the moment to stop waiting. The volunteer developer had planned to compute both by hand.

The object returned by the Message Batches API already supplies them. An example:

```json
{
  "id": "msgbatch_01HkcTjaV5uDC8jWR4ZsDV8d",
  "type": "message_batch",
  "created_at": "2024-09-24T18:37:24.100435Z",
  "expires_at": "2024-09-25T18:37:24.100435Z"
}
```

The `type` value `message_batch` marks the object as a Message Batch, and `id` is what polling requires. In this example `expires_at` falls exactly one day after `created_at`, which lines up with the rule that batches expire if processing does not complete within 24 hours. That limit differs from result availability: results can be downloaded for 29 days after creation.